# Design note: workspace attachments in the Anthropic Rust SDK

Several nested accessors under `client.organization()` in the Anthropic Rust SDK link one resource to another. Three are compared here: a federation rule's workspaces, a service account's workspaces, and a workspace's members. All three name their linking methods `add` and `remove` where other resources say `create` and `delete`.

The first two have matching shapes, down to the params type names.

| | `federation().rules().workspaces()` | `service_accounts().workspaces()` |
| --- | --- | --- |
| Base path | `/v1/organizations/federation_rules/{federation_rule_id}/workspaces` | `/v1/organizations/service_accounts/{service_account_id}/workspaces` |
| `add(WorkspaceAddParams)`, `POST` base | `FederationRuleWorkspace` | `ServiceAccountWorkspaceMember` |
| `list(WorkspaceListParams)`, `GET` base | `Page<FederationRuleWorkspace>` | `Page<ServiceAccountWorkspaceMember>` |
| `remove(WorkspaceRemoveParams)`, `DELETE` base + `/{workspace_id}` | `WorkspaceRemoveResponse` | `WorkspaceRemoveResponse` |

The table cells give the type returned when the call is awaited. The types for `add` and `list` differ by parent, while removal is named `WorkspaceRemoveResponse` on both sides. Neither accessor has `retrieve` or `update`.

Members are richer. On `client.organization().workspaces().members()`, the workspace is the parent, and a single member has its own address, `/v1/organizations/workspaces/{workspace_id}/members/{user_id}`. Three methods use it. `retrieve(MemberRetrieveParams)` sends `GET` and returns `WorkspaceMember`. `update(MemberUpdateParams)` sends `POST` and likewise returns `WorkspaceMember`. `remove(MemberRemoveParams)` sends `DELETE` and returns `MemberRemoveResponse`.

A helper that wraps all three accessors can therefore share `add`, `list` and `remove` as operation names, but it needs separate result types for each, and among the three it can offer reading or changing one link only for members.